A brand designer named Tomás packages his studio's style guide so that clients' coding assistants can follow it. The bundle holds written instructions, logos, two web fonts, a PDF, and a short demo video. He wonders which of these files a security review looks at.

His bundle reaches Claude Code as an MCP skill, meaning a skill served by a Model Context Protocol (MCP) server. Anthropic scans skills from some connectors, including third-party Directory connectors added on claude.ai, and the scan can skip these files:

* Images: PNG, JPEG, GIF, BMP, ICO, SVG
* Documents: PDF
* Fonts: WOFF, WOFF2, TTF, EOT
* Audio and video: MP3, MP4, WAV, AVI, MOV
* Common dependency lock files

Tomás's logos, fonts, PDF, and video are in formats on that list, so passing the scan doesn't show that those files were examined.